At month end, Tomás, the controller at a furniture wholesaler, exports transactions to a spreadsheet, checks balances in one tool, and posts adjustments in another. He would like to stop moving files around and do the close with fewer steps.

The Entendre plugin in the Claude marketplace describes that kind of workflow. Its listing says that, once Claude is connected to Entendre's Unified API, a user can browse accounts, query transactions, review balances, classify activity, create journal entries, generate reports, and keep their general ledger in sync. The listing states that all of this happens "without exporting data or switching tools," from a single conversation. For Tomás, that would mean asking about transactions, classifying them and creating journal entries in the same chat, as Entendre's listing describes it.